**Annotated message history: where the advisor nudge lands**

Consider a Haiku executor running with the advisor tool, a beta feature enabled by the `advisor-tool-2026-03-01` header that lets it consult a stronger advisor model. The nudge is a short reminder for a Haiku executor whose first assistant turn included no advisor call. With the application's `NUDGE_TURN` constant at its default of 2, the `messages` list grows like this:

1. **user**: "Build a concurrent worker pool in Go with graceful shutdown."
2. **assistant** (turn 1): calls one of your tools and not the advisor.
3. **user**: the `tool_result` blocks.
4. **user**: the nudge.
5. **assistant** (turn 2): responds with the reminder in view.

Entry 2 is checked in Python for an advisor call, which appears as a server tool block, and the flag persists across turns:

```python
advisor_called = advisor_called or any(
    block.type == "server_tool_use" and block.name == "advisor"
    for block in response.content
)
```

Entries 3 and 4 are consecutive user messages, which the API accepts. The reminder gets its own message instead of sitting as a sibling block beside the tool results. Anthropic's testing on Claude Haiku 4.5 and Sonnet executors found the two shapes behaved equivalently, and the separate message keeps the reminder clearly apart from tool output.

Entry 4 can read: "You have not consulted the advisor yet. If the task has a non-obvious design decision or a failure mode you haven't ruled out, call advisor now before committing to an approach."

At this position the executor has typically oriented itself on the task but has not yet settled on an approach.